**What is `processed_at` telling me?**

*Some Claude Managed Agents (beta) events have it empty. Python. Skip those?*

An empty `processed_at` means that the event is only queued, and a set value means that it has been processed. Skipping all queued events isn't what Anthropic's reference loop (Python 3.11+, `anthropic` 2.19.0+) does:

```python
if event.id in seen:
    return
if event.processed_at:
    seen.add(event.id)
elif event.type == "user.tool_confirmation":
    return
```

The ID joins `seen`, the set used to skip duplicates, only when `processed_at` is set, so the processed copy of a queued event still gets through later. A queued `user.tool_confirmation` (an allow or deny decision) is ignored, because the server can still drop it. Every other queued event falls through and is handled right away.